**Q: I realized mid-task that fast mode was on with several subagents running. If I hit `/fast` now, does the expensive rate keep going until they all finish?**

Not in Claude Code v2.1.354 or later. When you turn fast mode off while Claude is working, the running turn drops to standard speed from its next request to the model, and so do any running subagents and in-process teammates. You don't need to wait for the turn to end.

What you describe matches older releases. Before v2.1.354, the running turn and its subagents could finish in fast mode, the faster configuration with the higher per-token price.